# How to change a plugin's name in a Claude Code marketplace

These steps keep a renamed plugin entry in `marketplace.json` valid under `claude plugin validate`.

**1. Pick a name that works in a plugin id.** Claude Code identifies a plugin as `plugin@marketplace`. Each side of the `@` is limited to the letters a-z and A-Z, digits, `.`, `_`, and `-`, and its first character must be a letter or digit. With any other name Claude Code cannot install the plugin, and the validator's Error asks you to change that entry's `name`. An equivalent Error points at the marketplace's `name` when that side is at fault.

**2. Check it against the other entry rules.** Use kebab-case such as "my-plugin", because spaces are an Error. Make sure no other entry already has the name, since duplicates are an Error. Avoid Anthropic-sounding names: `Plugin name "x" is reserved: it passes as one of Anthropic's own` is an Error, and `Plugin name "x" reads as one of Anthropic's own` is a Warning.

**3. Record the old name in `renames`.** This map is keyed by old name. Each target must be a name in `plugins[]`, another key in `renames`, or `null`. In this fragment, `lint` points to another key, which points to a current entry:

```json
{
  "plugins": [
    { "name": "code-lint", "source": "./plugins/code-lint" }
  ],
  "renames": {
    "lint": "team-lint",
    "team-lint": "code-lint"
  }
}
```

**4. Validate.** Pass the marketplace root or the `marketplace.json` file to `claude plugin validate <path>`. Two Errors concern `renames.<old>`: `chain does not resolve (<reason>)` appears when a target is none of the three allowed kinds, and `target "x" is not a valid plugin name (PluginIdSchema)` appears when the target itself is malformed.